`AnthropicBedrock`, the Bedrock client in Anthropic's Python SDK, reaches a global endpoint on Amazon Bedrock (`bedrock-runtime`) when the base model ID is given the `global.` prefix. Global endpoints route requests dynamically for maximum availability.

```python
from anthropic import AnthropicBedrock

client = AnthropicBedrock(aws_region="us-west-2")

message = client.messages.create(
    model="global.anthropic.claude-opus-4-6-v1",
    max_tokens=256,
    messages=[{"role": "user", "content": "Hello, world"}],
)
```

This example calls Claude Opus 4.6. Models numbered 4.6 or lower don't support API version `2026-10-21` on Bedrock, which the latest SDK sends by default, and can return a 400 error. Install with `pip install -U "anthropic[bedrock]<2"`.